Kwame, a freelance developer, is writing a small typed client so that a customer can read and change workspace throughput caps on the Claude API. He wants the names in his code to match the official ones.

The Claude API reference for workspace rate limits defines three names he can mirror:

- `WorkspaceRateLimitType`, the rate limiter type, with values such as `fast_itpmca`, `fast_otpm` and `input_tokens_per_minute`
- `WorkspaceRateLimitValue`, an object
- `WorkspaceRateLimitUpdateValue`, also an object

The same reference covers the two endpoints his client will call. List Workspace Rate Limits is `GET /v1/organizations/workspaces/{workspace_id}/rate_limits`. Set Workspace Rate Limits is `POST /v1/organizations/workspaces/{workspace_id}/rate_limits/{rate_limit_id}`, which sets or clears overrides for one rate-limit group in a workspace.